**If I run `earnings-preview` from Anthropic's equity-research plugin and forget the ticker, it just fails, right?**

No. The `earnings-preview` slash command, part of the equity-research plugin in the `anthropics/financial-services` GitHub repository, covers both cases in its instructions to Claude: "If a ticker is provided, use it. Otherwise ask the user which company is reporting." When you supply a company ticker as the argument, Claude is told to build the pre-earnings analysis for that ticker. When you leave it out, Claude is told to ask you which company is reporting, so the ticker can be omitted when you start the command and the company named in your reply.